**Since one Microsoft Foundry option is hosted on Anthropic, I take it that one includes Managed Agents for interleaved thinking and only the Azure one lacks it?**

No, the two options match on this point. Microsoft Foundry (hosted on Anthropic) and Microsoft Foundry (hosted on Azure) both list interleaved thinking, Claude's reasoning between tool calls, under the Messages API alone. Neither has an entry for Managed Agents.

What separates them is the set of models: 17 Available under Anthropic hosting against 7 under Azure hosting. The feature is listed for Managed Agents on three other platforms, namely the Claude API, Claude Platform on AWS and Claude Models on Google Cloud (Anthropic managed).